**Why would my own confirmation come back to me on the stream, and what is `ProcessedAt` for?** *I've been ignoring these events in my C# Claude Managed Agents client.*

That echo is your go-ahead. With Managed Agents (beta), sending `"allow"` for a paused custom tool call doesn't yet license you to execute it, because a confirmation that is still queued can be dropped. Park the allowed call in a dictionary keyed by call ID, and run it only when the echoed confirmation has a non-null `ProcessedAt` and still says `"allow"`:

```csharp
case BetaManagedAgentsUserToolConfirmationEvent echo when echo.ProcessedAt != null:
    if (approved.Remove(echo.ToolUseID, out var confirmed) && echo.Result == "allow")
        await Run(confirmed);
    break;
```

Here `approved` is that dictionary, and `Run` is your helper that executes the tool and sends its result.